**Detecting late scan verdicts and waiting versions**

An inventory job on the Claude Enterprise Plugins API can overlook changes if it relies on a timestamp. A verdict that lands late alters only `content_scan`, and the timestamp stays where it was. A waiting version might not register at the time it is stored, though it does once members are served it. Saving each plugin's `latest_version_id` and comparing it on the next run exposes that case. The timestamp in question is `updated_at`, which is normally a signal of new content or a new served version.